Tomás builds software for recruiting agencies. For each agency that installs his Zoom Marketplace app, he wants to schedule a call and also fetch a list of users, and he needs the right paths for both.

The example `ZoomAPIClient` in the Zoom plugin's Marketplace Publishing & ISV Guide, a class created with a customer's account ID, includes a method for each:

```javascript
  async createMeeting(userId, meetingData) {
    return this.request('POST', `/users/${userId}/meetings`, meetingData);
  }
  
  async getUsers() {
    return this.request('GET', '/users');
  }
```

A meeting is created with `POST /users/{userId}/meetings`, and users are listed with `GET /users`. Both go through the class's `request` method, which fetches a valid token for the account and prefixes the path with `https://api.zoom.us/v2`. The guide's usage example passes `me` as the user ID:

```javascript
const client = new ZoomAPIClient('customer_account_id');
const meeting = await client.createMeeting('me', { topic: 'Team Sync' });
```

Tomás would build a client with each agency's account ID and call the method he needs.